**One cache setting for the whole fleet?**

The platform lead at a payroll software vendor wants a single caching policy. Her Claude Opus 5.6 workloads include a lint-fixing bot whose commands finish in seconds and a release agent whose regression suite runs for half an hour.

One setting fits these two poorly. The prompt cache defaults to 5 minutes and can expire during a long command, so the release agent is the candidate for the 1-hour cache duration. In Anthropic's testing with Claude Opus 5.6, the 1-hour cache lowered the cost of tasks with long commands by about 20–25 percent.

Writes to the 1-hour cache cost more, however, and that measured saving applies to tasks with long commands. The lint bot's commands never approach 5 minutes, so it can stay on the default. Pick the duration per workload.